`recording`, `phone` and `caption` are the three Zoom Video SDK UI Toolkit components that require a paid plan, according to the partner-built Zoom plugin for Claude. The `recording` component provides cloud recording, `phone` lets a participant join by phone audio, and `caption` gives live translations. Every other component listed for this pre-built video chat interface, including `video`, `chat` and `share`, is marked as not needing a paid plan.